# Code review: upgrading a computer use agent to Claude Fable 5.2

The Python agent under review calls the Messages API on the Claude API and on Amazon Bedrock. It uses the computer use tool `computer_20251124` and the advisor tool (beta), with Claude Fable 5.1 advising. The pull request changes one line:

```python
model = "claude-fable-5-1"  # Before
model = "claude-fable-5-2"  # After
```

**Bedrock model ID.** `claude-fable-5-2` is right everywhere but Amazon Bedrock. That path needs an inference profile ID, for example `global.anthropic.claude-fable-5-2`, sent to `bedrock-runtime`. No other Bedrock endpoint serves this model.

**Computer use on the Claude API.** The `computer_20251124` entry will return a 400 error here, as on every platform except Bedrock. Please declare the `computer_toolset_20260801` toolset, leave out `name` and the display dimensions, remove the beta header, and update the agent loop for the toolset.

**Computer use on Bedrock.** Claude Fable 5.2 and Claude Mythos 5.2 accept the earlier tool there. With the InvokeModel API, the request body includes:

```json
{"anthropic_beta": ["computer-use-2025-11-24"]}
```

**Advisor.** An advisor has to be at least as capable as the executor it advises. With a Claude Fable 5.2 executor, the current Claude Fable 5.1 advisor produces a 400 `invalid_request_error`, and Claude Mythos 5.1 would too. Use `claude-fable-5-2` or `claude-mythos-5-2`. The same would apply to an advisor on a Claude Managed Agents agent.

**Remaining breaking changes.** Those comments cover two of the four. Please also check that no edit to earlier turns fails the prefix check (a 400 error), and that any retry onto Claude Fable 5.1 can proceed without Claude Fable 5.2's thinking blocks, which Claude Fable 5.1 can't read.